Lena, a marketing analyst at an outdoor gear retailer, is building a quarterly report. Her spreadsheet combines search counts, ad click prices and ranking hardness scores from outside tools with her company's own results and a forecast, and she worries that the columns define things differently.

Automations.app's Keyword Research Skills plugin, available in the Claude marketplace, includes `keyword-metrics-methodology` for this kind of problem. The listing describes the skill as reconciling five things: keyword volume, CPC (cost per click), difficulty, first-party performance and forecast methodology. It does so "without mixing incompatible definitions." Each column in Lena's sheet corresponds to one of the five: search counts are volume, click prices are CPC, hardness scores are difficulty, her company's results are first-party performance, and the way her forecast was built is its methodology.